A low memory limit carried over from an older install can starve the egress gateway after self-hosted Claude Managed Agents on Kubernetes is upgraded from 0.17.0 or earlier. If the gateway exhausts its memory, sandboxes can be cut off. Look at whether your sandbox values file holds a limit below `1Gi` and whether your upgrade command includes `--reuse-values`. If either is so, give `egress.gateway.resources.limits.memory` the value `1Gi`.